Run-to-run spread on an unchanged configuration is the measured reason behind second runs in the model × effort cost walk for Claude apps. In one cost search, the winning cell (a particular model tier at a particular effort level) passed the eval at 11 of 20 on a single repeat. Later, the identical configuration drew 6 of 20. Because one repeat can swing that far, a pass whose margin over the quality floor is inside the noise bar is run again before promotion to incumbent.